**How fast does billing stop when I drop someone from a Linked billing app's Test users list, and how far does it reach?**

It is quick and it is broad. In Linked billing, a beta on the Claude API, removing a test user ends every connection to your app that the person approved. New requests that bill those organizations typically stop within about 10 seconds and are refused with `user_profile_billing_not_authorized`.

The reach can extend past test setups. While Anthropic is reviewing a change to an app that is already live, the ended connections can include one to a customer's organization. Before you confirm a removal in the Claude Console, work out which connections that person approved.